**An older Claude Code version as the cause of a repeated login prompt**

If first-launch setup in Claude Code asks for a login from someone who has already signed in, the installed version is one thing to check. Older releases displayed the prompt during setup regardless of sign-in state, and updating Claude Code removes that cause. The releases that behaved this way are those earlier than v2.1.290.